**Forum reply: "Can I treat words and tokens as the same thing with Claude?"**

You asked whether a 500-word English prompt is a 500-token prompt on the Claude API. You can't assume so, and the reason lies in what a token is.

Tokens are the smallest individual units that a language model works with. One token may match a whole word, but it may equally be a subword, a single character, or, in the case of Unicode, a byte. Your word processor's count therefore measures something different from what Claude processes.

It is easy to miss this, because you send text and read text. In between, the series of characters that you give Claude to evaluate is encoded into a series of tokens, and the model processes those. At the "text" level they typically stay hidden, and they start to matter when you look at the model's exact inputs and outputs, as you are doing now.

Another commenter told you to divide your character count by 3.5. That advice has two limits. The figure of approximately 3.5 characters per token is for English, and it describes the Claude models that came before the newer tokenizer. Claude 4.7 and later models and Claude Mythos Preview use the newer one, which turns the same text into approximately 30 percent more tokens, so dividing by 3.5 comes out low for them.

No single ratio covers Claude as a whole, since the characters per token vary with both the model and the language. For an exact number, run your prompt through token counting, and do it with the model that you plan to use.